**Q: Apart from the tools for services, workflows, and secrets, does CodeWords give Claude anything else to work with?**

Four more tools appear in the CodeWords listing on the Claude marketplace:

```
consult_docs
search_templates
run_code
todo_write
```

These fall outside the three larger groups in the plugin's tool list. Those groups are the service tools such as `edit_service` and `deploy_service`, the workflow tools such as `run_workflow` and `get_workflow_logs`, and the user secret tools such as `set_user_secret`. Counting `consult_docs`, `search_templates`, `run_code`, and `todo_write`, the CodeWords plugin for Claude lists 20 tools altogether.